**Google Cloud KMS route: a second label**

Google Cloud KMS is one of three clouds where a platform's customer can create a key for Enterprise Frontier Safeguards (EFS) on Claude Platform. The customer works through Anthropic's Google Cloud customer-managed encryption key (CMEK) guide. At the point where the guide adds the organization label, the customer adds one more, `anthropic-efs-user-profile`, and sets it to their user profile ID in lowercase. They finish by sending the key's full resource name to the platform company, which registers the key.